**New to this: how do I add one metadata key and delete another on a Claude Managed Agents session in Amazon Bedrock without resending everything?**

Send only the keys you want to change. In the beta Update Session endpoint (`POST /anthropic/v1/sessions/{session_id}`), the `metadata` body parameter describes changes to the session's metadata. A key set to a string is added, or replaced if it already exists. A key set to null is deleted. Leaving out `metadata` altogether keeps the metadata as it is. Avoid setting the whole field to null, since that doesn't clear anything. This body sets `foo` to `bar` and deletes a key named `draft`:

```json
{
  "metadata": {
    "foo": "bar",
    "draft": null
  }
}
```